A head of legal plans to install several legal assistants and dreads describing her company again for each one.

The plugins in Anthropic's claude-for-legal repository share one company profile:

```
~/.claude/plugins/config/claude-for-legal/company-profile.md
```

The cold-start-interview skill of the ai-governance-legal plugin looks for that file. If it exists, the skill reads it and shows a one-line confirmation of name, practice setting, company, industry and jurisdictions, with the option to say 'update'. Once she confirms, it skips the company questions and goes to the plugin-specific ones.

If the file doesn't exist, the skill asks the company questions and writes the shared profile following `references/company-profile-template.md` in the plugin root. It tells her: "I've saved your company profile — the other legal plugins will read it and skip these questions."